**Web, desktop and notifications when Claude mobile apps are blocked**

A member whose organization has blocked the Claude mobile apps will find no change from that block when using Claude on the web, even through the browser on a phone. The same holds for Claude Desktop, and the member may continue to receive push notifications. These are the stated limits of the Mobile app restriction setting, which Owners on Team and Enterprise plans manage in Organization settings.